Starting over with a new bucket name is the fix when a new Amazon S3 bucket has IAM roles with fixed names such as `anthropic-efs-ingest`. Delete the External Storage (the Admin API's registered customer-owned bucket for Enterprise Frontier Safeguards, in beta), register the new name, and build from the setup file Anthropic provides. The symptom at activation is a first `message` beginning "Anthropic could not assume the verify role". That text has other possible causes, to be checked in order: a setup not created from the file, then a blocking AWS organization policy.